**Claude Code v2.1.265 and default prompt recording**

Claude Code v2.1.265 is the minimum version that records an `append` or custom system prompt by default. Recording means that the prompt from a session's first request is reused until the session is compacted. The Claude Agent SDK bundles Claude Code, and a new enough version ships in the TypeScript Agent SDK from v0.3.265 and in the Python Agent SDK from v0.2.153.